**How to move a Python application from Vertex AI to Claude Models on Google Cloud (Anthropic managed)**

Google operates Vertex AI. Anthropic operates Claude Models on Google Cloud (Anthropic managed), which is the Claude API served through a Google Cloud project. Migrating from the first to the second takes one check and five changes.

**Check first: data location.** Vertex AI offers regional and multi-region endpoints, and the Anthropic-managed platform has no equivalent. Its location remains `global`. Settle whether that suits the workload before touching code. The available control is US-only inference, requested with `inference_geo: "us"` on each request and priced at a 1.1x multiplier, as on the Claude API.

**Then make the changes.**

1. Complete first-time setup: a Marketplace subscription, two services to enable, and an Anthropic organization.
2. Grant `roles/claude.user` on the project to the identity that will call the API.
3. Swap `AnthropicVertex` for `AnthropicGoogleCloud`, a beta client installed with `pip install -U "anthropic[google_cloud]"`.
4. Set the project ID and the workspace ID, which starts with `wrkspc_`.
5. In older model IDs, change the `@` that precedes the date to a hyphen.

```python
from anthropic import AnthropicGoogleCloud

# reads ANTHROPIC_GOOGLE_CLOUD_PROJECT and ANTHROPIC_GOOGLE_CLOUD_WORKSPACE_ID
client = AnthropicGoogleCloud()
```

After the move, stop planning around Vertex AI's feature limits. They do not govern this platform, which follows the Claude API apart from its own documented exceptions. Should a model ID then return a 404 `not_found_error`, the organization lacks access to that model, and the application needs a different one.